**Where do bash and the file tools come from in a self-hosted Managed Agents setup?**

They come from the worker process you run. In a Claude Managed Agents `cloud` environment, where Anthropic runs the container, the built-in tools arrive via `agent_toolset_20260401`. In a `self_hosted` environment, tool execution happens on your infrastructure, so your worker has to supply them. There are three ways to get them. `EnvironmentWorker`, the Python, TypeScript and Go SDK helper that polls for work and executes tools, has a default set. You can also use `beta_agent_toolset(env)`. Finally, the `ant` CLI worker provides a set of its own, which is fixed.